**Refused requests are free, right? I was going to leave them out of the cost totals in my Claude ticket routing evaluation.**

Keep them in, because some Claude refusals are billed. A refusal is a Claude API response whose `stop_reason` is `"refusal"`, meaning Claude declined the request. Anthropic's Python evaluation function for ticket routing therefore reads the token usage before it checks for a refusal, and hands it back even on the declined path:

```python
usage = message.usage
if message.stop_reason == "refusal":
    return "", "", False, usage
```

In this code, `message` is the result of `client.messages.create()`, and the returned values are the summary, the intent, the correctness flag and the usage. With `usage` available for every ticket, declined ones included, your cost-per-classification calculation can account for billed refusals.